Anthropic's xlsx skill (anthropics/skills repository) requires zero formula errors: Claude is never to ship while the recalculation script `recalc.py` reports `errors_found`. The one exception is a sound formula showing `#NAME?` because it depends on a formula in the `not_computed` list, which holds those LibreOffice cannot evaluate. If Claude thinks an error predates its edits, it must prove this by loading the original file with `data_only=True` and looking at that cell, since an introduced error looks exactly like an inherited one.